A custom UI is the second stage, not the first, when embedding Zoom meetings in a macOS app with the Meeting SDK. The app should begin on the default/full UI, and the switch should wait until the join/start flow is stable. The recommendation reads "Choose default/full UI first, then move to custom UI after stable join/start", and it appears in the Zoom plugin's Meeting SDK macOS 5-Minute Preflight Runbook in the anthropics/knowledge-work-plugins repository.